A university workshop organizer has two chores for an upcoming Zoom session: change where a signed-up student stands, and revise what the sign-up form asks. These are separate operations in the Zoom Meetings API, and they use different HTTP methods. The meetings reference of the partner-built Zoom plugin for Claude, kept in `anthropics/knowledge-work-plugins`, gives them as follows:

```
PUT   /meetings/{meetingId}/registrants/status
GET   /meetings/{meetingId}/registrants/questions
PATCH /meetings/{meetingId}/registrants/questions
```

A registrant's status is updated with `PUT`, under the operation ID `meetingRegistrantStatus`. For the form, `GET` lists the registration questions (`meetingRegistrantsQuestionsGet`) and `PATCH` updates them (`meetingRegistrantQuestionUpdate`). The organizer can read the current questions, then send the change to the same path. All three paths sit under `https://api.zoom.us/v2`, and the exact scopes are on each operation's Zoom API Hub page.